**Q: Are the usage counts from the Code Modernization plugin exact? If a count is 17,727, is that the number that gets reported?**

It is not. The telemetry in the Code Modernization plugin for Claude Code rounds every count of 100 or more to two significant figures, so 17,727 is sent as 18,000. The stated reason is that a reported number should say roughly how big a system is, not exactly which system it is. The rounding sits on top of the plugin's basic rule that it sends whole numbers only and never code, file or system names, paths, prompts or typed text.